Files in the Claude Files API persist until they are deleted or reach their optional expiry, and each organization has 1 TB of total storage. To remove one you have finished with, hand its ID to `client.files.delete` in Python. That works without a beta header from SDK 0.124.0 onward. Amazon Bedrock and Google Vertex AI do not have the Files API.

```python
import anthropic
from pathlib import Path

client = anthropic.Anthropic()

uploaded = client.files.upload(file=Path("report.pdf"))
# ... use the file in messages ...
client.files.delete(uploaded.id)
```